Clients, partners and new hires may have no account on the tool that a team uses for its notes. A user working in Claude can still reach them by sending a note as an email, which the recipient is able to read without signing up. This works for any note and any recipient, according to the Claude marketplace listing for Jetpost, the shared-inbox plugin that provides the feature.